**Telling whether the sign-in or the cloud API failed in Claude Tag**

Suppose Claude reports in a thread that an AWS or Google call returned 403, and the message is AWS's or Google's own error text instead of a reason starting with "request blocked". That detail shows the exchanged credential was obtained and used, so the refusal came from the cloud service. In Claude Tag's federated agent access, which connects AWS roles and Google Cloud identities, this case is a 403 after a successful exchange. Look for a missing IAM permission, a Google API that requires its own OAuth scope, or a VPC Service Controls perimeter, among other possible causes.